A release bot on Claude Sonnet 5.5 has two slow custom tools. One gathers comments from a public issue tracker, and the other pushes the new version to production. The developer plans to let both run in the background and think about safeguards after launch.

For async tools on the Messages API, safe handling of output is planned before building. An async call is answered first with a `tool_result` marked `status: "running"`, and its output arrives in a later message while the conversation has gone on. The concern applies when a tool returns text from outside the developer's control, as the public comments are. It matters most when a tool takes a risky step, such as a deploy or a payment. Anthropic's guide "Handle async tool output safely" is the thing to read first.